**Before setting `sshHostProgramsPreinstalled`**

`sshHostProgramsPreinstalled` is the Claude Desktop key for SSH hosts with preinstalled programs, and it calls for three preparations. First, check that the device runs a Claude Desktop version that supports the key, since a version that doesn't recognize it can turn off other settings. Second, decide whether to hold the device's updates. Third, install the remote server and Claude Code that match the device's Claude Desktop version on the hosts it connects to.